A 429 status from the Claude API's batch creation call, `POST /v1/messages/batches`, is worth inspecting beyond the status line. Any API method can return the general HTTP errors, and Create a Message Batch also has one error of its own that uses status 429. That error is identified by the field `error.details.error_code` in the response body holding the value `enforced_spend_limit_reached`.